**When history from a fallback turn is rejected**

Imagine an earlier turn on the Claude API was refused and retried on another model through server-side fallback (beta), leaving a `fallback` block in the content. The client sends that history back but omits the `server-side-fallback` beta. Lacking the beta, the API doesn't accept a content block of that type. It answers with a 400 `invalid_request_error` whose message is `messages.{i}.content.{j}: Input tag 'fallback' found using 'type' does not match any of the expected tags: {tags}`.